An engineering director at a logistics firm has been asked to bring an AI coding tool to several hundred developers. Before committing, she wants to read what has worked for other big organizations instead of guessing at a rollout plan.

Anthropic published an article for readers in her position on May 14, 2026: "How Claude Code works in large codebases: Best practices and where to start." It belongs to "Claude Code at scale," a new series covering best practices for engineering organizations building with Claude Code at enterprise scale. According to the article, the most successful Claude Code deployments share a set of recognizable patterns across three areas: configurations, tooling and org structure. Anthropic notes that version control, team structure and accumulated conventions shape every deployment, but says the patterns generalize and make a good starting point for teams considering adoption.